**Permissions for reviewing flagged messages**

*Some of our messages get flagged by automated safety monitoring, and my team wants to review them. Which API is that on Claude Platform on AWS, and what IAM actions does it use?*

That is the Safety Cases API, which your team uses to review messages that automated safety monitoring flagged. Four actions in the `aws-external-anthropic` namespace authorize it:

| Action | Routes |
| --- | --- |
| `RevealAccountComplianceReviewCases` | `GET /v1/compliance/review/cases` and `GET /v1/compliance/review/cases/{id}` |
| `RevealAccountComplianceReviewNotices` | `GET /v1/compliance/review/notices` |
| `RevealAccountComplianceReviewItem` | `GET /v1/compliance/review/items/{id}` |
| `RespondToAccountComplianceReviewCase` | `POST /v1/compliance/review/cases/{id}/respond` |

Listing cases and fetching a single case share one action. All four require `Resource: "*"`.